"Certify query" is the Claude Data setting that marks a chart's query as officially approved. Certified queries are in beta, on by default on Team plans and off by default on Enterprise plans. To certify:

1. Open a chart's query and edit it.
2. Turn on "Certify query."
3. Add any instructions for Claude in "Additional context."
4. Click "Test."
5. Click "Publish."

The query shows as certified after a check finishes.